To learn when a person at Anthropic has looked at its data, an organization on Claude Platform can read `anthropic_access` events. One such event is produced for each view that falls within the feature's coverage. Some data in an organization lies outside that coverage, so the events are not a record for all of it. The feature that supplies these events is called Access Transparency.